# Troubleshooting: Claude doesn't see my open file in a Microsoft 365 app

**Applies to:** the Claude for Excel, PowerPoint, Word, and Outlook add-ins when Claude works across apps. This capability needs a Pro, Max, Team, or Enterprise plan and a direct Claude account sign-in.

**Symptom:** A file is open on screen, you ask Claude to use it from another Microsoft 365 app, and Claude doesn't see it.

**Check 1: Is the add-in activated in that app?** Having the file open is not enough, because the Claude add-in must also be active in the app that holds it. The menu path depends on the operating system:

- Mac: Tools, Add-ins
- Windows: Home, Add-ins

**Check 2: Is working across apps turned on?** Open Settings in the add-in and look for "Let Claude work across files". Pro and Max plans have it on by default, while Team and Enterprise plans default to off. The toggle is per-device, so enable it in every app that you want to coordinate from.

**Check 3: For Outlook, is the right item open?** Claude's access in Outlook covers the email or event that is currently open and nothing else. If you want figures pulled from a particular thread into an Excel model, open that email first.

**What won't fix it:** Telling Claude to open the file or switch to it. Claude has no ability to create, open, close, or switch files directly, so the files and add-ins have to be open already, with the feature turned on.

Once cross-app mode is enabled, connected-app indicators appear in the sidebar when other Excel, PowerPoint, Word, or Outlook sessions are linked.